`hubspot-scoring.md` is a reference file belonging to the lead-triage skill in Anthropic's small-business plugin. It lives in the GitHub repository anthropics/knowledge-work-plugins, at `small-business/skills/lead-triage/reference/hubspot-scoring.md`. The file covers three things the skill needs in order to score leads from HubSpot: the names of the fields to pull, the weights given to each scoring signal, and the defaults for the ideal customer profile (ICP), meaning the kind of company that counts as a good fit.